Gustavo wants a brainstorming mode in his writing app where the agent only talks and uses no tools at all. He spread the TypeScript Agent SDK's `BUILTIN_TOOL_NAMES` constant into the `disallowedTools` option, then saw the agent call a tool from a connected MCP server anyway.

`BUILTIN_TOOL_NAMES` (alpha, Agent SDK v0.3.301 or later) lists names of Claude Code's built-in tools, but it leaves out MCP tools and some built-in tools. A deny list built from it blocks only what it names, and Claude can still use the tools the constant leaves out. To deny every tool, set `disallowedTools: ["*"]` instead:

```typescript
import { query } from "@anthropic-ai/claude-agent-sdk";

for await (const message of query({
  prompt: "Suggest five titles for my essay",
  options: { disallowedTools: ["*"] },
})) {
  console.log(message);
}
```